A manufacturer is launching a kiosk that answers questions about power tools and wants the Claude model with the most distant guaranteed runway. The engineer looks for firm end dates and finds none for current models.

Active models, those fully supported and recommended, show "N/A" for deprecation and only a tentative retirement date worded "not sooner than". That date is the earliest point, not a scheduled shutdown. The latest ones are:

| Model | Not sooner than |
| --- | --- |
| `claude-opus-5-6` | December 21, 2027 |
| `claude-sonnet-5-6` | December 21, 2027 |
| `claude-fable-5-2` | November 9, 2027 |
| `claude-mythos-5-2` | November 9, 2027 |

The engineer shortlists the two December models. These dates apply on Anthropic-operated platforms such as the Claude API; Amazon Bedrock and Claude Models on Google Cloud (Google managed) set their own schedules.